A dental-lab software team runs the same desktop routine, entering crown orders into an old scheduling program, on two models: Claude Haiku 4.5 for some jobs and Claude Opus 4.6 for others. The config file has a single field for the beta header, and the developer is unsure whether one value covers both.

It does not. Claude's computer use tool, which gives Claude screenshot, mouse and keyboard control, is in beta on these older models, and the required header depends on the model:

- Claude Haiku 4.5 needs `computer-use-2025-01-24`, with tool version `computer_20250124`.
- Claude Opus 4.7, Claude Opus 4.6, Claude Opus 4.5 and Claude Sonnet 4.6 need `computer-use-2025-11-24`, with tool version `computer_20251124`.

The config should therefore store a header per model. The header goes on every request. In the SDKs it is passed through `betas` (`Betas` in C# and Go) in the beta namespace.